**Someone edited our Claude Code settings for the contractors group last week and now things look off. Can I see what it was before?**

Yes. Group configurations, the per-group server-managed settings available on Enterprise plans, keep a version history, and so does the catch-all for everyone else. On claude.ai, go to **Organization settings > Claude Code > Managed settings**, open the configuration, and select the **Advanced** tab. Beside `settings.json` you'll find a version menu. Versions are identified by when they were saved and who saved them, so pick the one you want and read its settings. If the person who saved it has since left your organization, the menu shows **Unknown organization member** in place of a name. You can also restore a version from there.